Resources and Prompts are two Model Context Protocol (MCP) primitives beyond tools listed in the `build-mcp-server` skill of the mcp-server-dev plugin. Resources are triggered by the host app, not by Claude, and expose docs, files or data as browsable context. Prompts are triggered by the user through a slash command and suit canned workflows, with "/summarize-thread" as the skill's example. The skill notes that most servers start with tools and never need the other primitives, but says knowing about them prevents reinventing wheels.